**The approval prompt in my Rust app shows only a tool name such as "search". For MCP tools in Claude Managed Agents, is there more to display?**

There is. In the Rust SDK for Managed Agents (beta), an `AgentMcpToolUse` event has `mcp_server_name` alongside `name` and `input`. Join the server and the tool into one label and hand that to your approval logic, whether it asks a person or applies your own rule:

```rust
// in the AgentMcpToolUse(call) arm, when evaluated_permission is Ask
let name = format!("{}/{}", call.mcp_server_name, call.name);
let allowed = approve(&name, &call.input);
```

Here `approve` is a function you write. Send its verdict with `BetaManagedAgentsEventParams::user_tool_confirmation`, using `call.id`. If nobody is watching the run, deny, and don't allow every paused call.